**Is it true that Cove cached most of its prompt when calling Claude?**

That is correct, according to Mike Chu, co-founder and engineering lead at the visual AI workspace company Cove. He said, "We cache about 70% of our prompt, mostly examples that drive good outcomes for our users." Chu named prompt caching, which stores part of a prompt for reuse across requests, as a key differentiator for Claude. The other differentiator he named was Claude's large context window, the amount of content a model can take in at once. In his words, "Claude's larger context window allows for nuanced steering of responses in a cost-effective way."